`references/math.md` in the `k12-check-for-understanding` skill (GitHub: anthropics/k12-teacher-skills) has Claude write 1–3 items and choose their format by rigor. Conceptual items may be multiple choice, multiple select or constructed response (CR, where the student writes the answer), whichever reveals the understanding rather than the computation. Procedural checks rely mainly on CR and allow at most one multiple-choice item. Application items are CR, with the student's approach and reasoning visible.